An IT administrator at a translation agency is asked to set up Claude so that the operations team can ask about the freelance translators the agency pays. Out of habit, he notes the address that each new tool talks to, and he wants to know which host this one reaches.

The Wingspan plugin for Claude includes a connector, also named Wingspan, and the plugin's Claude marketplace listing states that it connects to `api.wingspan.app`. That is the address for his notes. The connector is one part of the plugin and sits alongside components such as `finding-contractors` and `checking-payments`. The plugin as a whole lets users ask Claude about the contractors they pay through Wingspan, what they owe them and what is holding up a payment.